**What a successful vault credential lookup shows in the Claude API**

A successful reply for one vault credential, as Anthropic's example shows it, identifies the record with `id`, `type`, `vault_id` and `display_name`. It carries timestamps in `created_at` and `updated_at`, plus `archived_at`, whose example value is null. Two nested objects, `auth` and `metadata`, complete it. These fields make up the sample 200 response of the beta Claude API endpoint Retrieve a Credential, `GET /v1/vaults/{vault_id}/credentials/{credential_id}`.